**I assumed Adspirer Search Ads was just a reporting add-on that pulls numbers out of my ad accounts. Is that how it's pitched?**

No, the pitch is broader than reporting. The Claude marketplace listing for Adspirer Search Ads describes the plugin as "an AI performance marketer for search engine marketing (SEM) that works like a member of your team." In other words, the listing presents it as something that does the marketing work itself: researching competitor ads, then planning, launching and running search campaigns on Google Ads and Microsoft Advertising (Bing Ads). Reporting is included, but it is one function among several. The teammate comparison is the listing's own description of the product.